Widening the set of people who can contribute to product development is a benefit separate from making each individual more productive, and Anthropic's Figma case study credits Claude with that widening, using the word "democratizes." The person quoted on it is Alex Mullans, a product manager at Figma, the company whose Figma Make prototyping product runs on Claude. In his view, people throughout an organization can all "contribute more effectively to the design process."